**`billing:attribution offline_access`**

`billing:attribution offline_access` is the pair of scopes to ask for when sending a customer to approve your Linked billing app (Claude Platform, beta) if you want a refresh token:

```
billing:attribution offline_access
```

You can ask for `offline_access` only after turning on **Offline access** on the app's **Permissions** tab. Do this before customers link. If you enable it later, every linked customer must approve again to give you a refresh token, and you don't unlink them first.